**Worked example: rolling a Docker Compose stack back to 0.16.x**

An operator runs self-hosted Claude Managed Agents on Docker Compose and redeploys the 0.16.x release that ran before an upgrade. The stack uses one extra file, `docker-compose.egress.yml`, and default timings.

**Idle cleanup.** This feature deletes an idle session's `/workspace` files. The new `.env` has no `CMA_SANDBOX_WORKSPACE_KEEP` line, so there's no value to write down and the 7-day default applies. She adds `CMA_SANDBOX_WORKSPACE_KEEP=0` to the old and the new `.env`. The line is safe even on a release without idle cleanup.

**The outage.** She stops clients, lets running sessions finish where they can, and stops the workers that she started herself. Sessions can lose files when 0.16.x or earlier starts, so she copies the ones that she needs now. Recovering such files afterward is possible only on Docker Compose.

**The terminal.** Compose would pass the three `ANTHROPIC_` values to the server, which uses them for model calls, so she clears them. She lists every Compose file, and would include a `docker-compose.override.yml` if one existed. A custom project name would be exported as `COMPOSE_PROJECT_NAME`.

```bash
unset ANTHROPIC_BASE_URL ANTHROPIC_API_KEY ANTHROPIC_AUTH_TOKEN
export COMPOSE_FILE=docker-compose.yml:docker-compose.egress.yml
unset CMA_SANDBOX_WORKSPACE_KEEP
```

The last line matters because a terminal value overrides the `0` in `.env`.

**The wait.** Idle sandboxes need time to save their memory store files. The rule is 1 minute longer than `CMA_SANDBOX_MAX_IDLE` in the new `.env`, so with defaults she waits 2 minutes.

**The swap.** In the new Compose directory:

```bash
docker compose stop sandbox
docker compose down
```

In the old Compose directory, where the command waits until the server is ready:

```bash
docker compose up --build -d
```